**Shouldn't the agent MCP server picker list every MCP tunnel we've created on Claude Platform? One of ours never shows up.**

The picker is filtered. A tunnel appears only when it meets both conditions: it belongs to the same workspace as the session, and it has at least one active certificate.

Each condition has its own fix. For a tunnel with no active certificate, register a CA certificate. For a tunnel created in a different workspace, open the session in the workspace where it was created. MCP tunnels are a research preview feature on Claude Platform.